**Q: I'm new to Claude Cowork and keep retyping "I'm a marketing manager, keep it brief, use bullet points" at the start of every task. Can it just remember that?**

Global instructions do this. They're standing instructions that apply to every Cowork session, suited to your preferred tone, output format, or background about your role. To add them:

1. Go to Settings > Cowork.
2. Click "Edit" beside Global instructions.
3. Type your text in the box and click "Save."

If your message box has no "Chat" and "Cowork" options, you have the new Claude experience that combines the two. There, global instructions are part of Instructions for Claude, under Settings > Your Claude (Settings > Account in the older Settings layout), and they cover every conversation. Cowork requires a paid plan.